Summing `usage.iterations` gives the total tokens consumed and billed for a Claude Messages API request that used threshold compaction (beta `compact-2026-01-12`), which summarizes older context at a token trigger. The array has an entry per sampling iteration, including the additional one that writes the summary. That step is billed and counts toward rate limits. The top-level `usage.input_tokens` and `usage.output_tokens` cover only non-compaction iterations, so they fall short whenever a new compaction ran.